The **Cases, transcripts** entry is found by selecting a workspace at platform.claude.com/settings/workspaces in the Claude Console and looking under **Data retention**. For Enterprise Frontier Safeguards (beta) on Claude Platform on AWS, it should name the bucket you selected under **Safety Case and Transcript storage**. If the entry is missing or names another bucket, contact your Anthropic account team before real traffic. If it says **Not copied to your storage**, select the bucket under that setting on the workspace's Data retention page and click **Save**.